Anyone wanting to know how many vulnerabilities Anthropic has discovered using Claude and passed on to the maintainers of open-source software can look to a tally that Anthropic keeps as a running count. Identifier records and a disclosure ledger accompany that number. Together they make up Anthropic's coordinated vulnerability disclosure dashboard.